Marcus runs internal tooling at a large retailer, where one Claude Tag Bundle is attached to dozens of Slack channels. His report keeps showing exactly 20 rows per request, and he wants bigger batches.

Twenty is the default page size of List Bundle Targets, the beta Claude API endpoint that lists the organization-owned Slack channels and workspaces a Bundle is attached to. The optional `limit` query parameter sets the number of items per page and accepts values between 1 and 100.

```bash
curl "https://api.anthropic.com/v1/organizations/claude_tag/bundles/$BUNDLE_ID/targets?limit=100" \
    -H 'anthropic-version: 2026-10-21' \
    -H 'anthropic-beta: experimental-claude-tag-2026-10-21' \
    -H "Authorization: Bearer $ANTHROPIC_API_KEY"
```

The maximum is 100, so a Bundle with more targets than that still needs several requests, linked by the `page` cursor.